Potency assays, immunogenicity monitoring across the whole of development, and a demonstration of manufacturing consistency are the points singled out for a biologic, and post-market safety studies (REMS) may also be required. Overall, the clinical data needed resembles what a new drug application (NDA) calls for. This summary of biologics license application (BLA) requirements is the position of the clinical-trial-protocol skill, a Claude Code skill for preliminary trial protocols that Anthropic publishes in its anthropics/healthcare GitHub repository.